The platform team at a language-tutoring company wants school traffic to run in a newly created workspace, and a teammate has drafted a script that renews every token the instant the setting is saved.

The script needs a pause. In Linked billing (Claude API, beta), requests made with a customer's own access token run in the OAuth app's default workspace. The move begins like this:

1. Confirm that the operator service account, the account that bills linked customers, is a member of the new workspace.
2. On the app's **Client authentication** tab in the Claude Console, click **Change workspace**, select the new workspace, and click **Save**.
3. Wait a few minutes for the change to reach `auth.claude.com`.

A refresh during that wait can return tokens that still run in the earlier workspace. The earlier workspace must stay unarchived for now, because archiving revokes its customers' OAuth tokens.